**Must I strip other activity types from my Activity Feed export before running `axt-verify events FILE`? And what kinds of bad rows make it fail?**

No filtering by type is needed. `events FILE` skips rows of other activity types without failing them.

For Access Transparency events, `axt-verify` reconstructs the leaf, the entry committed in your organization's transparency log (beta), from the event data. If reconstruction is impossible, it reports a verification failure with exit status `1`. Examples include a documented field whose value is not a string, a duplicated field name, a missing `type`, and a `type` that is an unrecognized variant of an Access Transparency type. So a row belonging to another activity type is ignored, while a row with no `type` at all fails.